Every Monday, a financial adviser named Priya briefs clients who hold a little crypto. She cares about broad market measures and headlines rather than individual contracts, and she wants to know whether a Claude add-on has anything for those two needs.

The CoinDesk Data & Indices Connector for Claude has two index tools and one news tool:

```
fetch_index_tick
fetch_index_ohlcv
fetch_news
```

An index is a single measure that tracks a market or a group of assets. The connector's marketplace listing says it gives access to regulated indices and benchmarks, and the two tools beginning with `fetch_index_` are its index tools. The suffix `ohlcv` is the common abbreviation for open, high, low, close and volume. For news there is exactly one tool, `fetch_news`, which appears last in the listing. Priya adds the connector from its CoinDesk page with Add to Claude.